**My trial has stopping criteria for individuals and different ones for whole cohorts. Can I merge them into one list in the NIH/FDA protocol template?**

No, they should stay apart. Section 7.2, Participant Discontinuation/Withdrawal from the Study, in the template from the anthropics/healthcare repository asks for a list of reasons participation may be discontinued. It acknowledges that distinct discontinuation criteria for participants and for cohorts may be appropriate. When a protocol has both, the two sets should be listed separately, and the distinction between them must be stated clearly. In your case, that means one list for individual participants, a second for cohorts, and an explanation of how they differ.